**Q: I'm not a lawyer, I just run brand protection. Does the ip-legal takedown skill treat me the same as counsel?**

Not quite. If the `## Who's using this` part of your practice profile shows a non-lawyer, the takedown skill in the ip-legal plugin (anthropics/claude-for-legal) adds to its pre-delivery gate. It tells Claude to ask whether you have reviewed the DMCA takedown with an attorney. If you haven't, Claude is to generate a short brief you can bring to one, covering the work, ownership, the accused use, the licensing check, the fair-use analysis, the signer and the service provider. The skill's argument is that a few thousand dollars of attorney time now is materially cheaper than a suit under 17 U.S.C. §512(f).